**Why an exported variable disappears but the directory stays**

An agent on the TypeScript Agent SDK that runs `export DEBUG=1` in one call finds the variable gone in the next, because shell state such as exported environment variables is not carried forward. The working directory does survive, even into later turns of a multi-turn session, within limits on which directory changes are kept. A variable can be set in the same call that needs it:

```typescript
const input: BashInput = { command: "export DEBUG=1 && npm test" };
```

This is how the built-in Claude Code `Bash` tool behaves.